Only one person in a Claude Enterprise organization is the primary owner, and the Admin API shows that person as `primary_owner`. Someone able to manage the members reads as `membership_admin`, while an organization owner reads as `owner`. A person whose permissions arrive through custom roles attached to their groups appears as `managed`, and a standard member appears as `user`. No member carries two of these at once, because the five are the possible values of a single organization role.